The Claude Security plugin's report spec sets its quality bar with a made-up SQL injection example. It rejects text like "The code may be vulnerable to SQL injection. Consider using parameterized queries as a best practice." The accepted version states that any unauthenticated caller of `GET /users?name=` can read every row of the `users` table, locates the bug at `api/app.py:3` in `get_user` (CWE-89), traces `name` from `handlers.py:41` into the SQL string, notes that `validate_name` checks length only, and gives the exploit:

```
GET /users?name=' OR '1'='1
```

That input makes the WHERE clause tautological.